**How do I keep eval hill-climbing away from my retrieval code?**

*The loop can rewrite the system prompt of our Claude app all it likes, but the retrieval module is off limits. Where do I say so?*

Put it in the scope table, which is part of the plan you approve before `/claude-api hillclimb` (the loop that runs an eval, changes code and reruns) touches any file. The table has two columns, "will change" and "won't touch". For your case it could read:

| will change | won't touch |
|---|---|
| system prompt | retrieval module |
| tool descriptions | model choice |

Its job is to show at a glance exactly which files and knobs are in play, so read it closely and correct anything in the wrong column before you say yes.